**Writing a request factory in C#. For which model IDs should it switch on server-side refusal fallback?**

Seven: `claude-fable-5-2`, `claude-fable-5-1`, `claude-opus-5-6`, `claude-opus-5-5`, `claude-opus-5`, `claude-sonnet-5-6` and `claude-sonnet-5-5`. For those models, include these two properties by default on the Anthropic C# SDK's beta messages call (`client.Beta.Messages`):

```csharp
Fallbacks = new Default(),
Betas = ["server-side-fallback-2026-07-01"],
```

With that opt-in, a request declined in a category that has a recommended fallback model is re-served by that model within the same call, and refusals in other categories stand. Without it, a refused request stops.

Have the factory consider the platform as well as the model, because this beta is documented only for the Claude API and Claude Models on Google Cloud (Anthropic managed).